**One repository for claude.ai and Claude Code**

A single Git repository is enough when a Team or Enterprise organization distributes its plugin both to claude.ai members through organization settings and to developers through Claude Code managed settings. The organization adds that repository in organization settings and registers the same one in managed settings. For this to work, the repository is set up as a marketplace: it holds the plugin along with a file that lists it, `.claude-plugin/marketplace.json`.